**Getting from a WSL session to VS Code**

While Claude works on a project inside a WSL 2 distribution on Windows, a developer may want VS Code attached to that distribution as well. Claude Code Desktop makes this connection with Remote - WSL, so VS Code comes up linked to the distribution that hosts the session. The action that does this in a Code tab WSL session is named "Open in editor".